How can a scientist get AI help with an analysis while keeping sensitive data to themselves? How do they request an answer that exposes its code, its assumptions and its sources so it can be verified? And after delegating an entire workflow, how do they test whether the output deserves trust? These three abilities are the stated outcomes of the Claude Academy beta course AI Fluency for Scientists.